**Create phase: financial deliverables from Claude**

Create is the last phase of a financial analysis workflow with Claude, following Retrieve (gathering data from integrated sources) and Analyze (interpreting it). Here Claude generates professional deliverables, including investment memos, presentations, financial models and interactive dashboards. The phase packages the completed analysis into formats suitable for decision-making and communication, such as a Word document memo for an investment committee or a PowerPoint deck for a client meeting.